Someone in each Model Context Protocol (MCP) group is responsible for regular meetings being scheduled and run, for agendas being set with participants and published ahead of time, and for notes being published. The same person must keep the charter and other documentation up to date, maintain the member list and access list at https://github.com/modelcontextprotocol/access, and recruit and retain members broadly across organizations and perspectives. These obligations fall on every Lead and, in interest groups, every Facilitator.